`archil/` is a Claude Managed Agents self-hosted sandbox demo in Anthropic's claude-quickstarts repository. It runs each session in an Archil persistent sandbox, a microVM created through the Archil Python SDK, with a 70 GB SEC EDGAR data set mounted as a shared disk. The host side is the `ant` CLI poller with a Python `on-work.py`. Every sandbox reads the same disk and checks out its own `reports/<session>/` directory for writing, so many analyst sessions run in parallel against one copy of the data.